The active `ant` profile is the one that your latest `ant auth login` created, and Anthropic's Terraform provider uses it for any default block that sets no `profile`, unless an environment variable comes earlier in the credential lookup order. On the Claude API, this matters when `ant auth login --profile research` signs you in to a different organization: the unaliased block now acts as `research`, and the provider halts with an error before a plan or apply starts. Restore the earlier identity with:

```bash
ant profile activate default
```